Lucía asked the Claude API for the telemetry destinations relevant to her support-bot workspace and got three results. Only one of them mentions her workspace ID anywhere, and she suspects a bug.

The result is consistent with how filtering works. In List Telemetry Destinations (`GET /v1/organizations/telemetry_destinations`, a beta organization endpoint), the `workspace_ids[]` query parameter returns destinations that cover at least one given workspace, and a destination covers a workspace in any of three cases:

- its `workspaces.type` is `all`;
- its `include` list has the workspace;
- its `exclude` list doesn't have the workspace.

Only the second case names the workspace. Lucía's other two results can be an organization-wide destination of type `all` and one whose `exclude` list leaves her workspace out. These rules apply only to IDs of the organization's own workspaces; any other ID matches no destination.